`SearchResultBlockParam` passes a search result to Claude in the Anthropic C# SDK. It sets a `Source`, a `Title`, the result's text in `Content`, and `Citations` to make the result citable. The block is an entry in the user message's `List<ContentBlockParam>`. Citations that refer to it come back in the response as `CitationsSearchResultLocation`.

```csharp
new SearchResultBlockParam
{
    Source = "https://docs.example.com/api",
    Title = "API Reference",
    Content = [new() { Text = "Rate limit: 1000 requests per hour." }],
    Citations = new() { Enabled = true },
},
```